Priya runs marketing for a small chain of bakeries. Her advertising numbers live in several separate dashboards, and she would like to ask questions about them in the same AI assistant she already uses for planning.

Windsor.ai Ads and Marketing Data is made for this job. It is a plugin listed in the Claude marketplace on claude.com, and it lets users analyze advertising and marketing data through Windsor.ai. The plugin works in three places: Claude, Cowork and Claude Code.

Priya can find the plugin at https://claude.com/marketplace/plugins/windsor-ai. The listing there offers an install option and a "View source" link to the plugin's source. The data reaches Claude through Windsor.ai, so she can analyze sources such as Google Ads and Instagram in whichever of the three products she works in.